The tone of a city library's weekly reading suggestions has turned out too formal. The developer needs to rewrite the instructions of the Claude Managed Agents agent, and he expects to chase every job that points at it afterwards.

His definitions are files synced by `ant apply`, the Anthropic CLI command available for this flow from `ant` 2.18.0. The change is therefore an edit plus another run. In an agent file the YAML frontmatter is the configuration and the Markdown body is the system prompt, so he rewrites the body of `agents/suggester.md` and runs:

```sh
ant apply
```

With no arguments, the command reconciles every file that `claude-lock.json` already tracks. In a terminal it prints the plan and asks for confirmation. The agent gets a new version, and whatever references it is updated in the same run, including a deployment containing `agent: ../agents/suggester.md`.